**Worked Example: From Budget Scenario to Default Plan with Lifesight and Claude**

A marketing manager has connected Claude to a workspace in Lifesight, a marketing measurement platform, through the Lifesight connector. She wants to explore a new budget and possibly make it her team's default plan.

She begins by asking Claude how the budget is allocated now and how alternative scenarios compare. The connector's budget-planning tools include `get_current_budget_allocation` and `compare_budget_scenarios`, and Claude can both compare scenarios and forecast outcomes. According to Lifesight's listing, results carry units and provenance, with unavailable data and limitations clearly identified.

Next she requests a scratch optimization. The related tools are `start_budget_optimisation` and `get_budget_optimisation`. Satisfied with the result, she asks Claude to save it as a named plan, which the connector does when requested. The planning tools for saved plans are `save_budget_plan` and `get_saved_plans`.

Her last request is to make the plan the workspace default. The connector cannot complete this step alone, because promoting a plan to default needs separate human approval inside Lifesight. The toolset includes `request_plan_promotion` and `get_approval_status`, but the approval itself has to be given by a person in Lifesight.

Throughout the session, no money moved. Comparing scenarios, forecasting, running scratch optimizations and saving plans through the Lifesight connector do not transfer money, make payments or alter spending on advertising platforms.